**Region settings nobody sent**

Reviewing a log, a junior developer named Ife notices region settings in the response for a Workspace she created, although her request contained only a name and tags. She worries that a teammate's script altered it.

These are defaults. When a request to the Claude API's Create Workspace endpoint, `POST /v1/organizations/workspaces`, omits the optional `data_residency` parameter, the response shows:

```json
"data_residency": {
  "allowed_inference_geos": "unrestricted",
  "default_inference_geo": "global",
  "workspace_geo": "us"
}
```

Here `"unrestricted"` allows all inference geos, `default_inference_geo` is the geo applied when requests omit the parameter, and `workspace_geo` is the region for workspace data storage, which is immutable after creation. To get other values, Ife sends `data_residency` in the body. The `default_inference_geo` must be in `allowed_inference_geos` unless that field is `"unrestricted"`.